**How a science lesson is grounded in the Learning Commons Knowledge Graph**

These are the steps that the `k12-lesson-differentiation` skill (anthropics/k12-teacher-skills) gives Claude for a science lesson when the Learning Commons Knowledge Graph connector is available. Three tools are involved: `find_standard_statement`, `find_curriculum_lessons` and `find_materials_for_lesson`. Two others, `find_learning_components_from_standard` and `find_standards_progression_from_standard`, hold no data for science standards and must not be called.

1. **Resolve the standard.** Call `find_standard_statement` with `academicSubject="Science"`, adding `jurisdiction="<state>"` if the state is known. Keep the verbatim text of the Performance Expectation (PE) and its `caseIdentifierUUID`. A Texas teacher needs `jurisdiction="Texas"`, because Texas uses TEKS Science. Any state-specific standard that comes back is used with its code and text verbatim.

2. **Find the lesson.** Call `find_curriculum_lessons` with `author="OpenSciEd"` and exactly one lookup mode per call: `ordinalName`, `lessonName` or `caseIdentifierUUID`. The call retrieves lesson context. If the teacher named the lesson without uploading or linking it (Scenario B3), it is also how the lesson gets identified.

3. **Confirm, then fetch materials.** If several candidates return, show the teacher each `fullOrdinalName` and `lessonName` and wait for confirmation. Then call `find_materials_for_lesson(lessonIdentifier)` and extract the anchoring phenomenon, the unit driving question, the lesson's investigative phenomenon or question, its position in the unit storyline, the foregrounded science and engineering practices (SEPs) and crosscutting concepts (CCCs), and any routines or activity structures.

4. **Name the progression.** Using the lesson materials or graph data, identify the prior-grade PE or disciplinary core idea (DCI) element that the below-level scaffold routes students up from, and the forward PE that the above-level extension previews. Both are named verbatim, and leaving out either one is a critical failure.